**`The block is bound to a different conversation`: which edits cause it**

`The block is bound to a different conversation` is a Claude API error that applies to models with preserved thinking. It occurs when a thinking block is sent back after one of three things was changed: the system prompt, the tools, or a message positioned before the block. Dropping the invalid thinking blocks lets the conversation continue. To keep the error from recurring, append updates and leave previously sent content as it was.